**Q: Users say they can't remove a plugin that we distribute from our gateway, and it gets reinstalled over and over. How do I let them get rid of it?**

Look at how the plugin is marked in `marketplace.json`. In Claude Desktop v19.9903.0 (2026-12-10), third-party (3P) deployments changed how they treat plugins marked `required` in a `marketplace.json` on an organization's gateway or configuration server. The app began reinstalling those plugins at each sync, and people can't remove them. To let people remove one, mark it `auto_install` instead. Keep `required` for the plugins that everyone has to have, and use `auto_install` for the ones that people may take off.